A chat-app developer named Oren is fixing streaming code in Anthropic's Python SDK. When a late update in the stream carries an empty list, the assembled message keeps its older value. His condition checks whether the field is truthy, and an empty list isn't.

The `CLAUDE.md` guide in anthropics/anthropic-sdk-python describes this mistake as "Merging a delta that replaces." A streaming accumulator builds a snapshot of the message from stream events. According to the guide, a field on `message_delta` replaces the snapshot's value whenever it is present, even as `[]`. A truthiness test skips `[]`, so the guard has to be `is not None`.

Oren switches his check to `is not None`, and the empty list now overwrites the earlier value. The guide adds that a `signature_delta` also replaces, so he makes sure that event's value isn't merged with what came before.